**Q: Hi! I copied a Claude batch snippet without its header, and now `MessageBatchResult` and `MessageBatchProcessingStatus` are unresolved. Which module of the `anthropic` Rust crate has them?**

Both are in `anthropic::types::messages::batches`, together with the two types that you use to build requests for the Message Batches API, `BatchCreateRequest` and `BatchCreateRequestParams`. If your snippet also inspects why a message stopped, it needs `StopReason`, which lives one level higher, in `anthropic::types::messages`. This header covers all five:

```rust
use anthropic::types::messages::StopReason;
use anthropic::types::messages::batches::{
    BatchCreateRequest, BatchCreateRequestParams, MessageBatchProcessingStatus, MessageBatchResult,
};
```

`MessageBatchProcessingStatus` is the type that you compare against while polling a batch, for example with its `Ended` variant. `MessageBatchResult` is the enum that you match on for each result line.